An event loop that only prints what a Claude Managed Agents (beta) session streams is incomplete if tool calls can pause for approval. The loop must also respond to each paused call, by asking a person or applying a rule, and it should deny when the run is unattended instead of allowing everything. Such pauses can occur under the permission policy named `auto`, which Rust code writes as follows:

```rust
let policy = BetaManagedAgentsPermissionPolicy::auto();
```